Hard-coded in the config of a library's book recommendation kiosk are two numbers for calls per minute and tokens per minute. A volunteer developer copied them from a forum post months ago, and nobody knows whether they match reality.

Numbers from someone else's setup may belong to a different usage tier. The Claude API places each organization on a tier automatically, and the organization can move up later, so the values worth trusting are the library's own.

They are shown in the Claude Console on the Rate limits page:

https://platform.claude.com/spending/rate-limits

That page lets the organization view its rate limits, meaning its maximum requests per minute (RPM) and tokens per minute (TPM). The volunteer can replace the forum figures with those. The monthly cost cap lives on a different Console page, called Spend limits.